**Q: My parser crashed on a Safety Cases API message read because `details.content` was `null`. Bug on Anthropic's side?**

That's how the API signals that Anthropic can't return the flagged message's text. Make your parser accept `null` for `details.model` too, because it can also be `null` in this case.

The reason is in `details.content_unavailable_reason.type`. An abridged example:

```json
{
  "details": {
    "content": null,
    "model": null,
    "content_unavailable_reason": { "type": "not_captured" }
  }
}
```

`not_captured` means no copy of the message was stored. `stored_copy_unavailable` means Anthropic can't return the stored copy. For either reason, investigate the message with your own logs, which is where logging message IDs comes in.